"Building with the Claude API" is a course on Claude Academy. It contains eight quizzes and closes with a final assessment, followed by a completion badge. Most of the quizzes sit at the end of a module and test that module's topic: accessing Claude with the API, prompt evaluation, prompt engineering techniques, tool use with Claude, features of Claude, the Model Context Protocol, and agents and workflows. The final assessment is itself labeled as a quiz in the course outline.